Counting a conversation together with its system prompt, adaptive thinking setting and tool definitions takes a single Claude API call. The system prompt is sent as text blocks under `system`, the setting as `"thinking": {"type": "adaptive"}`, and each tool as a `name` plus an `input_schema` under `tools`. All of them sit beside `messages` and `model` in one body posted to `/v1/messages/count_tokens`:

```json
{
  "model": "claude-opus-5-5",
  "system": [{"type": "text", "text": "Today's date is 2024-06-01."}],
  "thinking": {"type": "adaptive"},
  "tools": [
    {
      "name": "get_stock_price",
      "input_schema": {
        "type": "object",
        "properties": {"ticker": {"type": "string"}},
        "required": ["ticker"]
      }
    }
  ],
  "messages": [{"role": "user", "content": "What's the S&P 500 at today?"}]
}
```